After each race, a marathon organizer's timing system writes `report.pdf` to a folder. Volunteers will ask Claude about it all week, so the developer wants a short TypeScript script that hands the PDF over once.

The Files API on Claude Platform fits: it stores the upload, and later Messages API requests reference it by `file_id`. The complete upload is:

```typescript
import Anthropic, { toFile } from "@anthropic-ai/sdk";
import fs from "fs";

const client = new Anthropic();

const uploaded = await client.files.upload({
  file: await toFile(fs.createReadStream("report.pdf"), undefined, {
    type: "application/pdf",
  }),
});
```

The helper `toFile` is a named import from the SDK. It receives the read stream, `undefined` and an object giving the type, and it is awaited inside the call. The code needs SDK 0.119.0 or later and no beta header. Files may be up to 500 MB, and neither Amazon Bedrock nor Google Vertex AI offers this API.